The dashboard for a warehouse inventory agent stays blank, although the session is clearly working. Its Ruby loop checks `event.type == "agent.message"`, and that test never passes.

In the Ruby SDK for Claude Managed Agents (under `client.beta`), an event's `.type` is a Symbol. Comparing it with the string `"agent.message"` fails, so the comparison must use `:"agent.message"`. A typical loop pattern-matches with `case event.type`, gives each handled type an `in` branch, and ends with an `else` branch that ignores the other event types:

```ruby
stream = client.beta.sessions.events.stream_events(session.id)

stream.each do |event|
  case event.type
  in :"agent.message"
    event.content.each { |block| print block.text }
  in :"session.status_terminated"
    break
  else
    # ignore other event types
  end
end
```

Events that the developer sends, such as `type: "user.message"`, are written with plain strings.